**High win rate, identical style**

Imagine a Claude app whose drafted emails each beat the baseline in a head-to-head judgment, yet all of them now share a single style. A judge that sees only one case's two candidates has no view of the whole set, so it cannot notice the sameness. Apps exposed to this risk need a diversity metric, either programmatic or computed at the set level, running beside the pairwise judge. The failure that the metric guards against is cross-case mode collapse.